A vague claim in a review reply can be replaced with the specific change that the business made. One owner swaps the drafted phrase "we've changed how we order parts" for "we now order the part before the tech leaves," which describes the real fix, and that edit goes into the voice profile notes. The owner is Ray of the sample business Okonkwo Mechanical, and the episode comes from the example report of review-reputation, a skill in Anthropic's small-business plugin.